**Custom tools in Claude Managed Agents: how they work**

Claude Managed Agents, a beta feature that requires the `managed-agents-2026-04-01` beta header, gives an agent built-in tools such as `bash` and `read`. It also accepts custom tools, which are operations your own application implements. They are the counterpart of user-defined client tools in the Messages API. The work is divided between two parties: you declare which operations exist and what they return, and Claude chooses when to call them and with what arguments.

Execution stays on your side. During a session, Claude produces a structured request for the tool, your code performs the operation, and you send the result back into the session. Claude itself never runs a custom tool.

A custom tool is an entry in the agent's `tools` list with four fields: `"type": "custom"`, a `name`, a `description`, and an `input_schema`. In the Python SDK:

```python
agent = client.beta.agents.create(
    name="Weather Agent",
    model="claude-opus-5-6",
    tools=[
        {
            "type": "custom",
            "name": "get_weather",
            "description": "Get current weather for a location",
            "input_schema": {
                "type": "object",
                "properties": {
                    "location": {"type": "string", "description": "City name"},
                },
                "required": ["location"],
            },
        },
    ],
)
```

This agent has exactly one tool, `get_weather`. It has no built-in tools, because `agent_toolset_20260401` is not in the list.

Three kinds of name are off limits for a new custom tool: names beginning with `mcp__`, names beginning with `ant__`, and names identical to a built-in agent tool, such as `grep` or `web_fetch`. A request that uses one of them gets a 400 error.